**Reading an agent's `write` tool settings in Terraform**

To find out whether an agent has its `write` tool enabled, and which permission policy governs that tool's execution, a Terraform configuration reads two values: the Boolean `enabled` and the nested `permission_policy`. Neither can be set through the data source, since both are read-only. In the Anthropic Terraform provider (`anthropics/anthropic`, currently a public beta), they are returned by the `anthropic_beta_agents` data source under the path below.

```
items.tools.agent_toolset_20260401.configs.write.enabled
items.tools.agent_toolset_20260401.configs.write.permission_policy
```